**`client.getPollingClient()` in the Zoom Meeting Web SDK**

`client.getPollingClient()` is the first call for webinar polling in the Zoom Meeting Web SDK, as described in the Meeting SDK webinars reference of the partner-built zoom-plugin in anthropics/knowledge-work-plugins. The `client` here is the embedded SDK client created with `ZoomMtgEmbedded.createClient()`. The call returns a polling client, and that object's `isPollingEnabled()` method checks whether polling is available.

```javascript
const pollingClient = client.getPollingClient();
const isAvailable = pollingClient.isPollingEnabled();
```